A research software engineer in a biology lab is about to upgrade the Claude workflow on the lab's analysis code. She has two small questions: which line actually switches versions, and whether the line that passes the API key has to be rewritten.

The examples in the Claude Code Action migration guide answer both. The version is chosen in the step's `uses:` line. The v0.x examples have `uses: anthropics/claude-code-action@beta`, and the v1.0 examples change it to `uses: anthropics/claude-code-action@v1`. The `anthropic_api_key` input is written identically before and after, reading the key from a GitHub secret:

```yaml
- uses: anthropics/claude-code-action@v1
  with:
    anthropic_api_key: ${{ secrets.ANTHROPIC_API_KEY }}
```

Changing `@beta` to `@v1` is only part of the job if her file uses deprecated inputs such as `mode` or `direct_prompt`, because the guide lists those as breaking changes with their own replacements.